**Q: I've spent ages tuning my CLAUDE.md, hooks and permission rules in Claude Code. Shouldn't I be able to fire off a task and ignore it now?**

Not entirely. No amount of configuration in Claude Code replaces watching the start of a task and stepping in when Claude heads somewhere you didn't intend. The recommended habit for an interactive session is to watch the first minute and press `Esc` the moment Claude drifts. `Esc` stops the current turn and keeps everything up to that point, so you can redirect Claude from where it stands. If two corrections fail to fix the direction, run `/clear` to start over and write a better prompt instead of correcting a third time.